**Budget request: eval spend for a Claude API cost-reduction search**

*Purpose.* We want the cheapest Claude configuration that keeps our eval score at or above today's level.

*Why we vary model and effort together.* The cheapest option is frequently a stronger model at lower effort. A stronger model tends to spend fewer tokens on the same task, so it can win on cost and on score. Measurements give the direction of that saving but no fixed size, so this request promises no percentage. Our earlier habit, picking a model at default effort and then tuning effort, cannot find such a configuration.

*Why not run every combination.* A full factorial grid of tiers and effort notches would find it, but only by paying for each cell, and most cells are in the expensive corner. We will treat model × effort as one surface and use a staircase walk, which steps monotonically from the strongest tier's low-effort cell and leaves that corner unrun.

*How much this saves.* Possibly little. On a cheap eval the walk mainly buys a search we can pre-register, meaning we commit to the rules before seeing results. One measured program ran its entire grid for about $20 all-in.

*The frontier tier.* Where a frontier tier exists above the default top row, we keep it outside the grid as a quality probe and not as a cost candidate. It has repeatedly priced above the top row's medium-effort cell, and at about 7× the eventual winner in one measured migration. A cost-plausibility screen, which projects each tier's low-effort cost for our workload, decides whether that placement holds for us.